A `400` from `POST /v1/organizations/plugins` in the Claude Enterprise Plugins API can be caused by the target marketplace and not by the uploaded files. Two marketplace conditions trigger it: the marketplace is synchronized from Git, or it already holds 1,000 plugins. Resolve it by uploading to another `manual` marketplace, or change the repository instead.